A managing director who doesn't read code is reviewing a draft pitch deck and wants to tell by eye whether the comparison grid on one slide was built properly. The PowerPoint XML Reference from the Pitch Agent's pitch-deck skill (anthropics/financial-services on GitHub) offers a visual verification, which it describes as done in an exported image, alongside its programmatic check.

It lists three signs of an actual table object. Columns align perfectly regardless of content length, so a long company name in one row doesn't push the figures beside it out of line. Cell borders are consistent. Selecting the table selects all cells as a unit.

The reference requires verification after any table is created, because the alternative is text with separators posing as a table. It says such text cannot be edited by the recipient and will misalign when fonts change.